Self-serve for business users has always been the promise of business intelligence, in the view of one product manager at the video editing platform Descript, and she had never seen it actually realized until her company set up Claude Tag. Her statement carries a condition: Claude Tag, which brings Claude into Slack, had been given "immense context" for Descript's data. The remark comes from Jen Huhn, Descript's monetization PM, in Anthropic's guide to Claude Tag for startups.